The Common Room signals guide, which the Common Room plugin's account-research skill includes as signals-guide.md, counts documentation views and events among its 2nd-party community signals. Viewing a specific documentation page is interpreted as research into a specific feature, and the guide rates it high value if that feature is tied to an expansion area. Registering for or attending an event is interpreted as a strong engagement and intent signal.